Oliver, a mobile developer, tries to point Claude at the Mac that builds his team's app. The connection fails with a message that the installer doesn't include the programs. His colleague connects to a Linux server from the same office without trouble.

The difference is the host's operating system. Their company installed Claude Desktop on third-party (3P) with the offline installer, and its network blocks `downloads.claude.ai`. An SSH remote session needs two programs on the host, the remote server and the Claude Code engine. The offline installer includes both for Linux hosts, but neither for macOS or Windows hosts. When `downloads.claude.ai` is blocked, a session to a macOS or Windows host therefore fails with the message that Oliver saw.

On this network Oliver should connect to Linux hosts only, where Claude Desktop uploads its bundled copies over the SSH connection.